Two events end the life of an agent's files when self-hosted Claude Managed Agents runs on Kubernetes. One is the end of the session, and the other is the session going past an idle limit of your own choosing. Until either occurs, a stopped sandbox doesn't cost the session its data, which remains on the session's `/workspace` volume.